**Q: I just installed the law-student plugin. Can I skip the intro interview and build my profile with `/law-student:customize` instead?**

No. In the law-student plugin of Anthropic's claude-for-legal repository, customize only adjusts a profile that already exists. The skill tells Claude to start by reading this config file:

```
~/.claude/plugins/config/claude-for-legal/law-student/CLAUDE.md
```

If the file is missing, or still contains `[PLACEHOLDER]` values, Claude is instructed to stop there and say: "You haven't run setup yet. Run `/law-student:cold-start-interview` first — customize is for adjusting a profile you already have." The cold-start interview is the plugin's first-run intake, so complete it and come back to customize for later edits.